An accountant likes the report Claude helped her build in Excel last week but can't recall the steps. Her administrator, at a Claude Enterprise organization sending Office agents telemetry to a custom OpenTelemetry collector, can rebuild the session because users sign in through Claude.ai:

1. Filter spans by `user.email` (or `user.account_uuid`) and `session.id`.
2. Order `agent.query` spans by start timestamp. Each is one user turn, with `user.message` as the prompt and `document.url` as the file being worked on.
3. Order each turn's child `agent.tool_execution` spans by timestamp to list the actions taken. `tool.input` is what was attempted, `tool.output` is the result, and `tool.accept_decision` records whether the user explicitly approved.

Assistant response text isn't included in the spans. Amazon Bedrock, Google Vertex AI and gateway deployments carry neither `user.email` nor `user.account_uuid`.